Halfway through a long chat with a greenhouse monitoring assistant on Claude Opus 5.6, the grower plugs in a soil moisture probe. The `read_sensor` tool must now accept a new value, and the developer wants to keep the cached prompt.

The `inline-tools-2026-09-15` beta header handles this on the Claude API, Claude Platform on AWS, Claude Models on Google Cloud (Anthropic managed) and Microsoft Foundry. Append a system message to `messages[]` holding a `tool_addition` block with a full definition:

```python
{"role": "system", "content": [
    {"type": "tool_addition", "tool": {"type": "tool_definition", "definition": {
        "name": "read_sensor", "description": "Read a greenhouse sensor",
        "input_schema": {"type": "object", "properties": {
            "sensor": {"type": "string", "enum": ["temperature", "moisture"]}}}}}},
]}
```

From there on, this version replaces the earlier `read_sensor`, while `tools[]` stays exactly as first sent. Claude Sonnet 5 doesn't support mid-conversation tool changes. During the beta, the computer use and browser use tools can't be defined this way.